`supportsFastMode` marks an `inferenceModels` entry so that users can enable fast mode (faster answers at a higher per-token cost) in Code sessions of Claude Desktop on third-party (3P) 20.10192.0 or later. Two providers add conditions. On Google Cloud's Agent Platform, the setting works for Claude Fable 5.2, and `inferenceVertexRegion` must be `global`, `us`, or `eu`. On the Claude API with an API key, fast mode must also be allowed by the Claude Console organization that owns the key.